A chess-training site routes quick questions to `claude-haiku-5-5` and full game reviews to `claude-opus-4-8`. Its developer wants both to read saved notes about a player's openings and worries that only one of them can.

Both can. The memory tool, which lets Claude keep files that persist across conversations, is available on all Claude 4 and later models. These are the supported models listed for it:

```text
claude-fable-5-2
claude-mythos-5-2
claude-fable-5-1
claude-mythos-5-1
claude-fable-5
claude-mythos-5
claude-mythos-preview
claude-opus-5-6
claude-opus-5-5
claude-opus-5
claude-sonnet-5-6
claude-sonnet-5-5
claude-sonnet-5
claude-haiku-5-5
claude-haiku-4-5-20251001
claude-opus-4-8
claude-opus-4-7
claude-opus-4-6
claude-sonnet-4-6
claude-opus-4-5-20251101
```

The site's two models both appear there. Each request includes the `tools` entry `{"type": "memory_20250818", "name": "memory"}`, and the site's own handler carries out the file operations that Claude requests against the store holding that player's notes.